**Q: HIPAA and a BAA with Anthropic. Offered or not?**

Offered, on the commercial side. Among the compliance credentials Anthropic maintains for commercial products such as Claude for Work and the Anthropic API is a HIPAA-ready configuration, and a BAA is available with it.

Keep the scope in mind: that statement is made for the commercial products. Anthropic covers its consumer products separately, meaning plans such as Claude Free, Pro and Max, along with Claude Code when it is used by an account on one of those plans. Anthropic's Trust Portal has further information and takes requests for copies of compliance documentation.